Every week Daniel, a junior banker, asks Claude for a company summary, receives it, and only then explains how his team's pitch books are laid out. The reformatting eats his evening.

A simple habit helps: whenever a deliverable has to fit an existing workflow, name the skill you want and the format the output needs in the same prompt. Daniel has the strip profile Skill, which creates concise 1-2 page company summaries for pitch books and buyer lists. It is one of six Claude for Financial Services Skills, a research preview for Claude for Financial Services users granted access from the waitlist. He writes:

```
Create a one-page profile of ABC Corp for a buyer list, with key metrics first and investment highlights below. Please use the strip profile skill.
```

The habit isn't limited to those six Skills. It carries over to other deliverables from Claude that must match what a team already expects.